After tracing lost reasoning to an account line in the opening message, the developer of a podcast-scripting tool removes the line and plans to roll the cleanup out to every open chat on Claude Haiku 5.5. Doing that would break those chats once more.

Preserved thinking on the Claude API binds each `thinking` block's `signature` to the top-level `system` prompt, the set of `tools` and every message before the block. The check does not distinguish a repair from a bug: a fix that alters `system`, `tools` or the opening message is itself an edit to that record.

As a rule, then, conversations already running keep the `system`, `tools` and opening message from their last successful request, and some exceptions to this rule exist. The cleaned-up version is for conversations that start after the fix.